**Q: I have a spreadsheet of Claude API calls to evict from a Managed Agents `limited` sandbox. How do I decide where each one goes?**

Sort them by purpose. In Claude Managed Agents (beta), a call whose result the agent needs while the session is running becomes a custom tool, which your application runs. Keep the tool narrow and have the application check its input. Calls from a self-hosted worker are handled by running that worker on your own infrastructure. Calls that pass work between agents may suit multiagent orchestration, if the agents can run in the session's organization and safely share one sandbox, its files and its vault credentials. Everything left over, including calls that save vault credentials, runs from your own machine, CI or servers.